**Keeping tokens out of hook scripts in Claude Desktop SSH sessions**

Other users of a remote machine can read a hook defined in its Claude Code managed settings, and the hook's scripts as well, so a token left in either place is exposed to them. When copying a plugin's hook for Claude Desktop SSH sessions, move every secret to a separate file restricted to the people the hook covers, and make the script load it from there. That file isn't hidden from Claude, which runs as those people. Store only a secret that they and Claude may have.